**Overriding instructions for a single trial run**

For an interview-practice app, a developer wants to try a tougher interviewer persona in one Claude Managed Agents session without editing the saved agent. The persona lives in `prompt.txt`. The obvious plan is to pass a YAML body on stdin to `ant beta:sessions create` in Anthropic's `ant` CLI, with `agent.system` set to `"@./prompt.txt"`.

That plan fails. An `@path` string in a stdin body is normally replaced by the file's contents, but some nullable strings inside an object are exceptions, and `agent.system` on this beta command is one of them. The path itself is sent as text.

Passing the whole object as a flag loads the file. Add this to `ant beta:sessions create`, with the agent's ID in place of the dots:

```sh
--agent '{type: agent_with_overrides, id: ..., system: "@./prompt.txt"}'
```